**Porting a Python prototype to Go and Java services**

A hotel review summarizer began as a Python prototype. One team now rebuilds it in Go and another in Java, and neither finds the snake_case option names in its SDK.

The `web_search` and `web_fetch` settings of Claude Managed Agents are the same in every SDK, but the spelling follows the language:

| Python | Java, PHP | C#, Go |
| --- | --- | --- |
| `allowed_domains` | `allowedDomains` | `AllowedDomains` |
| `blocked_domains` | `blockedDomains` | `BlockedDomains` |
| `max_content_tokens` | `maxContentTokens` | `MaxContentTokens` |
| `user_location` | `userLocation` | `UserLocation` |
| `permission_policy` | `permissionPolicy` | `PermissionPolicy` |

These settings sit on entries of the agent toolset's `configs`, spelled `Configs` in C# and Go, where `enabled` is `Enabled`. Nested fields follow the pattern: `user_location.country` is `userLocation.country` in Java and PHP and `UserLocation.Country` in C# and Go.